The memory tool (`memory_20250818`), tool-result clearing and compaction are three context engineering features of the Claude API, and they address two different problems. Memory, which stores the agent's notes in an external `/memories` directory, solves the cross-session problem of carrying knowledge from one session to the next. Tool-result clearing, which drops old re-fetchable tool results, and compaction, which distills the context window into a summary, solve the in-session problem of context that keeps growing during a single session.